**Reference: The 15 Tools of Adspirer Search Ads**

The Claude marketplace listing for Adspirer Search Ads, a paid search agent plugin for Google Ads and Microsoft Advertising (Bing Ads), names 15 tools. They are grouped here by name for easier recall.

**Setup and status (5)**
- `start_here`
- `activate_ad_accounts`
- `get_connections_status`
- `get_tool_schema`
- `get_usage_status`

**Ad platform read and write (4)**
- `google_ads_read`
- `google_ads_write`
- `bing_ads_read`
- `bing_ads_write`

Reading and writing are split into separate tools for each platform. The `google_ads` pair serves Google Ads, while the `bing_ads` pair serves Microsoft Advertising.

**Other Google products (3)**
- `google_analytics`
- `google_search_console`
- `google_tag_manager`

**Research, audit and performance (3)**
- `competitor_ads_research`
- `audit_conversion_tracking`
- `get_campaign_performance`

The four groups add up as 5 + 4 + 3 + 3 = 15.

Some tool names echo tasks in the product description. The listing says that Adspirer audits conversion tracking, which is the recording of the actions that an advertiser counts as results, and `audit_conversion_tracking` carries that task in its name. Competitor ads research is matched in the same way by `competitor_ads_research`. Other stated tasks have no tool named after them: according to the listing, Adspirer also writes and refreshes copy for responsive search ads and raises a flag on anything that needs a human call.